A sales enablement manager covering customers in two languages wants a first-hand account of how a working rep, rather than an engineer, uses AI agents during an ordinary day. Anthropic published one on October 16, 2026: "How an Anthropic BDR in Japan runs his day with Claude Managed Agents." BDR stands for business development representative, and the author, Shahboz Ibragimov, holds that job on Anthropic's Japan team, where he shows Japanese companies how Claude can simplify and automate their workflows.

Ibragimov described how he clears his inbound queue and drafts bilingual customer emails with two products. Claude Managed Agents (beta) is Anthropic's managed agent infrastructure on the Claude Platform, and it runs his routine work. Claude Tag, which is Claude set up as a member of a Slack workspace, picks up anything that falls outside the routine. The article is listed as a 14-minute read.